Two engineers on a fitness-coaching app have finished managing their Claude Console organization from the terminal. One uses the `ant` CLI daily. The other installed it only for this task. Both want to stop running with elevated access.

Signing in with the `org:admin` scope made their `admin` profile the CLI's active one, and the cleanup depends on whether another profile exists. The daily user switches back to whichever profile was active before. Hers was `default`:

```bash
ant profile activate default
```

Her colleague has no other profile to return to, so he runs:

```bash
ant auth logout --all
```

That command revokes the tokens on the server and removes every profile and credential, which keeps the admin profile from remaining active.